A youth football league runs its fixture-planning agent's tools on a volunteer's Linux server. The secretary wants to fix a wrong pitch address in the agent's notes and see when it was written, so the volunteer starts sketching a file browser and a change log. Claude Managed Agents covers both. In a self-hosted environment, the memory files under `/mnt/memory/` are a synced working copy maintained by the SDK worker, `EnvironmentWorker`, and the memory store on Anthropic's side is the source of truth. Memory versions, redaction, and viewing or editing in the Console work as they do for cloud sessions, so the address can be corrected in the Console. A running worker writes remote changes to disk at its next sync. The agent's own memory reads and writes show up in the session's event stream as ordinary tool events.